`ant --version` on a tabletop-game publisher's build machine reports something older than 2.18.0, and the developer setting up a rules-question agent is not allowed to upgrade tools there.

For Claude Managed Agents, the primary setup path is definition files synced with `ant apply`, which needs `ant` 2.18.0 or later. A coding assistant in this spot should report the old version, offer the upgrade and ask before running an installer, without silently switching approach. Once the upgrade is declined, or `ant` cannot be installed, the SDK is the fallback: create the environment, then the agent, once, and keep both IDs.

```python
# ONE-TIME SETUP - run once, save the IDs
# 1. environments.create()
# 2. agents.create()
```

On Claude Platform on AWS or Claude Models on Google Cloud (Anthropic managed), these same calls go through that platform's own client.